**Kowalah plugin: is it true I can name my current project and get a draft back?**

Yes, that is how its listing in the Claude marketplace describes it. You tell the Kowalah plugin which project you are on, and it drafts the plan, brief or reply. The listing offers three examples of such a project: a campaign, an event, or leads going cold. A marketing leader whose leads have stopped responding, for instance, would state that as the project, and Kowalah would produce a draft to work from.